**Reading the result subtypes `error_max_turns` and `error_max_budget_usd`**

A Claude Agent SDK run that finishes with a result message of subtype `error_max_turns` stopped at its turn cap, and one with subtype `error_max_budget_usd` stopped at its spend cap. Both limits are off by default, so these results come from values set in the session options. The turn limit is `maxTurns` in TypeScript and `max_turns` in Python; the spend limit is `maxBudgetUsd` in TypeScript and `max_budget_usd` in Python.

```typescript
const options = {
  model: "claude-sonnet-5",
  maxTurns: 8,
};
```